The model allowlist is the list of models that an Enterprise admin allows for the organization. In the new unified Claude experience, shown in admin settings as Chat and Cowork unified, the allowlist applies to both kinds of work in a conversation. It covers the chat that every conversation starts as, and it also covers agentic work, which happens when the conversation moves into a Cowork cloud session to run code or work with files.